**What a terminal session needs to sync skills by default**

For claude.ai account skills to download into a Claude Code terminal session with no `CLAUDE_CODE_SYNC_SKILLS` variable set, having an account is not enough. The session has to be authenticated as that claude.ai account, and Claude Code has to be fetching feature flags (from v2.1.341, sync survives when only `DISABLE_TELEMETRY` or `DO_NOT_TRACK` turned fetching off and `ANTHROPIC_BASE_URL` isn't aimed at another host). When skills don't appear, the two conditions to check are therefore feature-flag fetching and the `/login` sign-in.